Kenji, a backend engineer adding document search to an app built on the Claude API, runs a paragraph through a colleague's Python function and gets back a long wall of decimals beginning with -0.054 and 0.015. He wonders whether the negative values mean that something broke.

Nothing is broken: the output is a text embedding, a numerical representation of the paragraph's meaning. The process is short. You feed text into an embedding model, such as VoyageAI's `voyage-3-large`, and the model outputs a long list of numbers, which is the embedding. Each number ranges from -1 to +1, so negative values are normal. The numbers represent different qualities or features of the input text. Kenji's RAG (retrieval-augmented generation) pipeline compares these lists to find the chunks of a document that are most similar to a user's question.